**Onboarding memo: what to know before adding a custom tool to our Ruby agent client**

Welcome. Our client drives Claude Managed Agents through the Ruby SDK's beta namespace, and your first ticket adds a custom tool, meaning one that our own code runs before reporting the output to the session.

Start with the permission field. You will already find it in the branch for `agent.tool_use` and `agent.mcp_tool_use`, where `event.evaluated_permission == :ask` marks a call paused for approval. Those pauses come from the `always_ask` policy, or from `auto` when it made no determination.

A custom call arrives as a different event, `agent.custom_tool_use`, and reading its `evaluated_permission` is the first thing your handler does. If the value is `ask`, confirm the call and only then run the tool. If the value is `deny`, leave the tool unexecuted and send nothing back for that call.

Once a permitted call has run, report what it produced:

```ruby
client.beta.sessions.events.send_(
  session.id,
  events: [{
    type: "user.custom_tool_result",
    custom_tool_use_id: "sevt_abc123", # the agent.custom_tool_use event's id
    content: [{type: "text", text: "All 42 tests passed."}]
  }]
)
```

The value of `custom_tool_use_id` is the `id` of the `agent.custom_tool_use` event itself, an `sevt_...` string. The output travels in `content` as an array of blocks.

One Ruby detail catches newcomers. Fields that you read from received events are compared as Symbols: `:"agent.message"` for `event.type`, `:ask` for the permission, `:requires_action` for `stop_reason.type`. Writing `event.type == "agent.message"` is the usual slip. The hash that you pass to `send_` follows the other convention and uses ordinary strings, as `type: "user.custom_tool_result"` does above.